**Why a connector can't reach the Claude for Microsoft 365 add-in**

A Claude for Government connector that authenticates with OAuth can't be delivered to the Claude for Microsoft 365 add-in. The same holds when even one of the MCP server's tools is switched off in the connector's tool policy. An administrator who wants a connector in the add-in therefore has to avoid both conditions. The add-in appears as **Microsoft 365** among the products to tick in the connector wizard, under the heading **Apply to**.